**Q: What does the quick start in the corporate-legal cold-start interview actually ask?**

It covers two things. In Anthropic's corporate-legal plugin (repository anthropics/claude-for-legal), the cold-start-interview skill tells Claude to ask only Part 0 and which modules are active. Part 0 is the opening block of the interview, covering your role, your practice setting and your integrations. Modules are the plugin's practice areas, such as M&A or entity management. Claude is then told to write the plugin's configuration with `[DEFAULT]` markers on everything else, so any setting you weren't asked about is labelled as a default instead of something you chose.